Work that someone else created can still be submitted to Anthropic, PBC by a contributor to the Claude for Financial Advisors project, provided it is kept apart from the contributor's own original submissions, which are called Contributions. Along with it, the contributor gives complete details of where the work came from and of every license or other restriction they personally know about. Related patents, trademarks, and license agreements are examples, and other restrictions count too. The clause that permits this is Section 7, "Third-Party Work," of the project's Individual Contributor License Agreement v2.2.